Judges are meant to receive files rather than a coordinator's rewording, so no mathematical summary in the coordinator's own words may appear where a judge will read it. The coordinator likewise stays out of the answer files that workers write: it checks for their existence with `test -s`, while a bookkeeping script determines if an answer is finished. Both restrictions apply to the orchestrating Claude session in the math-proof plugin's siege skill.